**`principal_id` and `principal_type` on `platform_api_key_created`**

`principal_id` and `principal_type` are optional fields on the `platform_api_key_created` activity returned by the Claude Compliance API's `GET /v1/compliance/activities`. For an identity-linked API key, meaning a key that acts as a user or a service account, `principal_id` is that identity's tagged ID. `principal_type` states the kind of identity, with the values "user", "service_account" or "unspecified". Keys that are not linked to an identity have neither field. This excerpt shows a key that acts as a service account.

```json
{
  "type": "platform_api_key_created",
  "principal_id": "svac_01HX...",
  "principal_type": "service_account"
}
```